**Telling typed skills from ones Claude chose**

Anneke maintains a set of Claude Code skills for her company's support engineers. She wants to know which ones people call deliberately and which ones Claude picks up unprompted, and so far she has been asking around in team meetings.

Claude Code's OpenTelemetry events can answer this. In version 2.1.126 (May 1, 2026), the `claude_code.skill_activated` event began firing for slash commands typed by the user, and it gained an attribute named `invocation_trigger` with one of three values:

- `"user-slash"`
- `"claude-proactive"`
- `"nested-skill"`

Anneke groups the event by `invocation_trigger` in her telemetry dashboard to separate typed commands from proactive and nested activations. Since the attribute was new in 2.1.126, she limits the comparison to data from engineers running that version or a later one.